**`ComputerToolsetConfigs` (Claude Messages API)**

`ComputerToolsetConfigs` is the object that holds per-member configuration for `computer_toolset_20260801` in the Claude Messages API. A member is one of the individual tools that make up the toolset, such as `zoom` or `wait`. The object has one optional field for each member tool, and each field is keyed by the member's name. That key is the same name that appears in the member's `tool_use` blocks.